The onboarding steps for Enterprise Frontier Safeguards (EFS) have a limit when a platform's customer serves Claude to customers of their own: they can give EFS only to that customer's internal use. If the customer is eligible and wants EFS, the platform has them say which requests are internal. Questions about EFS for that customer's own customers go to the platform's Anthropic account team.